Two screens that should match don't. At a furniture design studio, an Owner compares the settings page for the parts-library connection with the page for a newer one, and the older page has nowhere to create the credential that the developer asked for.

Both connections are MCP tunnels in Claude Enterprise, listed in claude.ai under **Organization settings > Tunnels**. A tunnel whose page has no **Connect tokens** section comes from the research preview. Such a page can also show a **Beta** badge or **Beta token**. The fix is to follow the procedure "Upgrading from research preview" for that tunnel.

The origin also matters when troubleshooting. For a research preview tunnel, the current troubleshooting instructions apply only on release 3.0.0 or later. On an earlier release, the studio either upgrades or contacts its Anthropic account team.